Files and projects in the new projects experience are exceptions to the Claude Compliance API rule that a 404 on a known ID usually means deletion. For a file, an ID from before its last save usually returns 404 although the file remains. For a project, the API doesn't return every project of this kind, so a 404 is no proof that the project or its files are gone.